Accuracy more than doubled for two models once they could request magnified crops of a chart: claude-sonnet-5 gained 31 points, going from 13% to 44%, and claude-fable-5 gained 44 points, going from 29% to 73%. The runs took place on 2026-07-18 against the public Claude API, in a single pass with free-form answers scored by a model judge. The tool tested was the Claude Cookbook zoom tool, and the benchmark was Chartography, Surge AI's public set of 100 questions about dense, real-world charts.